Questions pile up in the help channel that Dmitri, an IT administrator at a school district, looks after. Teachers post their problems but rarely think to call on Claude by name, so Dmitri goes through the channel and adds the mention himself under each message.

Claude Tag has a capability for this case, called proactivity. Proactivity lets Claude reply without being tagged, so a response from Claude does not have to wait for someone to tag it first.

Dmitri can learn about it in Claude Academy's course "Introduction to Claude Tag". The lesson is titled "Proactivity: let Claude reply without being tagged", and it is the second lesson in the part "Shape how Claude works in your channels". It follows the lesson on refining Claude's work through memory and instructions and precedes the one on putting recurring work on a schedule.